**Simple mode (`CLAUDE_CODE_SIMPLE`)**

Simple mode in Claude Code, identified by `CLAUDE_CODE_SIMPLE`, changed in two consecutive releases. Version 2.1.49 added the file edit tool alongside the Bash tool, allowing direct file editing in simple mode. Version 2.1.50 made the mode also disable MCP tools, attachments, hooks and CLAUDE.md file loading, for what the changelog calls "a fully minimal experience."